Samir is designing a spreadsheet import for an education platform and needs column headings for the user profiles his organization keeps on the Claude API. He also wants a way to recognize a profile's identifier when it appears in logs.

The example response of the List User Profiles endpoint, `GET /v1/user_profiles`, shows the shape of one profile. Its `id` starts with `uprof_`, as in `uprof_011CZkZCu8hGbp5mYRQgUmz9`, and its `type` is `"user_profile"`. Simple fields include `access_type` (`"application"` in the example), `name` (`"Example User"`), `enforcement_status` (`"unrestricted"`), and the timestamps `created_at` and `updated_at` (both `"2026-03-15T10:00:00Z"`).

Four fields are structured and will not fit a single plain cell without flattening: `enforcement_actions` is an array, empty in the example, while `metadata`, `external_user_details` and `programs` are objects.